**Q: We're about to poll every customer's link status nightly. Among 400, 404, and 503, which should the job retry and which need a person?**

Retry the `503`, with backoff. For the Linked billing status check, `GET /v1/user_profiles/{id}`, the other two point at something in the request:

* `400`: the beta header wasn't sent, or `oauth_app_id` (your app's client ID) isn't in the form of a client ID.
* `404`: no user profile with that ID exists.

Keep these rules specific to the status check. The unlink endpoint behaves differently: a missing beta header there yields `404`, and its `503` can mean that only some connections ended. Linked billing is part of Claude Platform OAuth, which is a Beta Service, so this behavior can change.